**Q: I'm designing a Claude Managed Agents setup with a lead, team leads under it, and about 30 specialists. Will subagents handle that?**

Not in that shape. Subagent delegation in Claude Managed Agents (beta) goes one level deep, so the team leads couldn't delegate further. A session is also capped at 25 child threads at a time, and idle threads count toward the cap. Advisor threads and the threads of a workflow run (a background program that runs many agents) are excluded from it.

Within those limits, subagents are the right pick in two situations: the agent should follow up with a subagent after receiving its report, or it needs specialists that you list, each with its own system prompt and tools.